**For Claude Tag Bundle credentials, is the auth update type made of exactly the same four options as the auth param type?**

Only half of them match. `BetaClaudeTagBundleCredentialAuthUpdate`, in the beta organization API, describes how a Claude Tag Bundle credential authenticates and is one of four types:

- `BetaClaudeTagBundleCredentialBearerAuthParam`
- `BetaClaudeTagBundleCredentialBasicAuthParam`
- `BetaClaudeTagBundleCredentialGCPServiceAccountKeyAuthUpdate`
- `BetaClaudeTagBundleCredentialOAuth2JWTBearerAuthUpdate`

The bearer and basic types are the same ones that `BetaClaudeTagBundleCredentialAuthParam` uses. The GCP service account key and OAuth2 JWT bearer options differ: here they end in `AuthUpdate`, while `BetaClaudeTagBundleCredentialAuthParam` uses versions ending in `AuthParam`.